# One service, two entrances: Notion from a Claude Managed Agents session

Notion can be reached through its hosted MCP (Model Context Protocol) server or through its REST API. The two use different auth systems, and they correspond to the two credential categories in a vault, the store whose credentials Anthropic manages for you.

| | Hosted MCP server | REST API called from `bash` |
|---|---|---|
| Vault credential type | `mcp_oauth` or `static_bearer` | `environment_variable` |
| Lookup key | `mcp_server_url` | `secret_name` (the env var name) |
| Does an `ntn_` integration token authenticate? | No | Yes |

**The MCP entrance.** Hosted servers such as `mcp.notion.com` and `mcp.linear.app` typically expect an OAuth bearer token, so a native API key is typically the wrong thing to store for them. Notion's case is definite: an `ntn_` token saved as the vault credential for the Notion MCP server will not work.

**The REST entrance.** The `ntn_` token belongs here. A CLI, an SDK or a `curl` command that reads its secret from an environment variable is served by an `environment_variable` credential. The sandbox holds an opaque placeholder, and the real token replaces it at egress on requests to the credential's allowed hosts.

Three limits apply to that route:

- The client has to place the secret unchanged in the headers or body. A secret in the URL path is never swapped in.
- Self-hosted sandboxes do not yet support this credential type.
- Replies are not redacted on the way back, so a host that echoes the token exposes it to the sandbox. Allow trusted hosts only.